**I moved `command` entirely into `platformOverrides` for a local MCP server, and some Claude Desktop on 3P devices lost the server. What did I break?**

The entry no longer has a `command` of its own. Older versions of the app ignore `platformOverrides` in a `managedMcpServers` entry and use the entry's values, and those versions, along with some later ones, drop a local entry that lacks its own `command`.

Until all devices are updated, put the Windows values in the entry itself. The other systems can go in the overrides:

```json
"command": "C:\\Tools\\mcp-server.exe",
"platformOverrides": {
  "darwin": { "command": "/usr/local/bin/mcp-server" }
}
```